**Reading the full error result in each Agent SDK language**

After the Claude Code CLI reports an error result and exits, the way to read the details depends on the Claude Agent SDK language. TypeScript code catches a plain `Error` from the rejected message loop, and its message has the shape `Claude Code returned an error result: <the CLI's own error report>`. Python code, on `claude-agent-sdk` 0.2.140 or later, can get the complete error result from an attribute of the exception:

```python
def report(error):
    print(error.data)  # full error result
```

That attribute is `data`, and the exception class is `ResultError`.